Priya is moving a billing module from an old language to a new stack, and her project's full test suite takes a long time. She wonders whether Claude will rerun everything after each small fix.

The `modernize-transform` command of the code-modernization plugin, which rewrites one legacy module in a target stack, answers this in Step 3, "Prove it, and prove the proof can fail". While iterating, Claude is told to run only the tests of the module being transformed. It changes into `modernized/$system/$module`, where `$system` and `$module` are the names passed to the command, runs the stack's test command, and shows the output. It fixes and reruns until the tests are green. The whole suite is run once, before Step 4, which is the step that writes the transformation notes.